The `duration` field in the Zoom Reports API has different units depending on the endpoint, as the partner-built Zoom plugin's "Minutes Calculation for Billing" guide notes. On a participant from `/report/meetings/{id}/participants`, it is in seconds and must be divided by 60 to get minutes. On the meeting from `/report/meetings/{id}`, it is already in minutes, and the guide uses it as the host minutes.

```javascript
const duration = p.duration; // Already in seconds
```

```javascript
hostMinutes: meeting.data.duration, // Meeting duration in minutes
```